Crunched's context searching and management system is the component that Anthropic's case study calls the company's core differentiator. Crunched, an AI Excel analyst built on Claude, developed the system before Claude Sonnet 4.5. For each task, it gathers precisely the right information, which enables accurate operations on Excel workbooks of any size.